A travel-booking startup prototyped its web-browsing agent in Python and is now porting it to a TypeScript backend. The engineer copying the request line by line needs to know whether the browser object goes into the tools list the same way. It doesn't. With the browser toolset class on Claude Platform, which is in beta in the Python and TypeScript SDKs, a hand-written loop that skips the SDK's tool runner passes the toolset differently in each language. Here `browser` is an instance of the team's driver, a subclass of `BetaAbstractBrowserToolset20260801`.

Python takes the instance itself:

```python
response = client.beta.messages.create(
    model="claude-opus-5-6",
    max_tokens=1024,
    tools=[browser],
    messages=messages,
)
```

TypeScript takes the serialized form from `toJSON()`:

```typescript
const response = await client.beta.messages.create({
  model: "claude-opus-5-6",
  max_tokens: 1024,
  tools: [browser.toJSON()],
  messages
});
```